By default, Claude Managed Agents (beta) uses a cloud environment, in which Anthropic runs an isolated container for each session and you host nothing. The quickstart, Get started with Claude Managed Agents, is built on one. Newcomers and anyone undecided should begin there, and should pick a self-hosted sandbox only when tools have to run on infrastructure under their control.